Before letting his team of JavaScript developers add a new security plugin to Claude, engineering lead Tomasz wants to know exactly which pieces come with it, so that he can explain them in a short internal note.

The plugin is Patchstack, listed in the Claude marketplace for connecting JS/Node projects to Patchstack. Under "What's included," the listing names two skills: `setup` and `next`.

His note can describe them by when each is used. The `setup` skill sets Patchstack up in the current JS/Node project, with a check of the packages for known vulnerabilities, runtime protection, and one link to connect a Patchstack account. The `next` skill is meant for use after that setup, and it reports where the project's Patchstack setup stands and the one thing to do now. Tomasz writes the two names, `setup` and `next`, at the top of his note.